**How one MCP prompt serves different documents**

A single "format" prompt on a Model Context Protocol (MCP) server can be used for whichever document the user picks, because the document's ID is supplied at request time. The prompt expects a `doc_id` parameter, and the client includes a value for it in the request. In Python the session call can look like this:

```python
result = await self.session().get_prompt("format", {"doc_id": doc_id})
```

The server's prompt function receives that entry as a keyword argument and builds it into the text. This mechanism is called argument interpolation.